Out of the box, Claude Opus 4.8 tends to launch fewer subagents, the helper agents to which a main agent hands parts of its work. The tendency is a default and is steerable through prompting. To change it, give the model explicit guidance about when subagents are desirable, naming the situations in your application where you want work handed off.